Keeping every record in a single tool with a single timestamp authority can make for one of the cleanest setups in an engineering-led organization. To get it, a team treats its Markdown artifacts as authoritative and has the legacy system point to files within commits. Claude Academy's AI-native SDLC playbook names this configuration "the repo as the source of truth".